budget-pacing is the item in the Whatagraph Marketing plugin for Claude that tracks pacing, meaning how spending progresses against a budget, across clients, channels and campaigns. The plugin's Claude marketplace listing names three things it reports: spend to date against plan, projected month-end or flight-end spend, and the daily spend needed to land on budget. A flight is the period over which a campaign runs.